# The I420 frame layout in Zoom Video SDK raw capture

The Zoom Video SDK for Windows hands raw video to an application as `YUVRawDataI420` objects, frames in the YUV420 format with the I420 planar layout. The Raw Video Capture example in the partner-built Zoom plugin of Anthropic's knowledge-work-plugins repository describes that layout as three planes stored one after another.

First comes the Y plane, which carries luminance (brightness) at full resolution and occupies width × height bytes. Next is the U plane, the blue-difference chrominance, and last is the V plane, the red-difference chrominance. Both chrominance planes are at quarter resolution, (width/2) × (height/2) bytes each. A whole frame therefore takes width × height × 1.5 bytes.

| Resolution | Y buffer | U buffer | V buffer | Total |
|---|---|---|---|---|
| 360p (640×360) | 230,400 | 57,600 | 57,600 | 345,600 |
| 720p (1280×720) | 921,600 | 230,400 | 230,400 | 1,382,400 |
| 1080p (1920×1080) | 2,073,600 | 518,400 | 518,400 | 3,110,400 |

All sizes are in bytes, and the 720p total is about 1.3 MB per frame.

The example's frame callback, `onRawDataFrameReceived`, follows this layout directly. After reading the dimensions with `GetStreamWidth()` and `GetStreamHeight()`, it works out the plane sizes and writes Y, then U, then V to an output file opened with `std::ios::binary`:

```cpp
size_t ySize = width * height;
size_t uvSize = ySize / 4;  // Quarter resolution

if (m_outputFile.is_open()) {
    m_outputFile.write(data->GetYBuffer(), ySize);
    m_outputFile.write(data->GetUBuffer(), uvSize);
    m_outputFile.write(data->GetVBuffer(), uvSize);
}
```